Long plans wear out a freelance app developer, who skims the renaming steps and then misses the one decision he would have changed. In "A field guide to Claude Fable 5: Finding your unknowns," dated July 6, 2026, Thariq Shihipar of Anthropic offers an example prompt that fixes the order of the plan:

```
Write an implementation plan in HTML, but lead with the decisions I'm most likely to tweak with: data model changes, new type interfaces, and anything user-facing. Bury the mechanical refactoring at the bottom, I trust you on that part.
```

The prompt sets the format, HTML. It puts three kinds of decision at the top: changes to the data model, new type interfaces, and whatever users will see. Mechanical refactoring goes last, because the prompt's author trusts Claude with it. The ordering serves the plan's purpose, which is to surface the things a reviewer might need to alter.